**Q: Could someone walk me through the life of an MCP prompt, from writing it to the model seeing it? I keep losing track of which side does what.**

The Model Context Protocol (MCP) prompt workflow has five steps:

1. You write a prompt relevant to your server's functionality and evaluate it.
2. You define it in your Python MCP server with the `@mcp.prompt` decorator.
3. Clients can request the prompt at any time.
4. The arguments a client provides become keyword arguments in your prompt function.
5. The function returns formatted messages ready for the AI model.

The server side owns the prompt's definition and builds the messages. The client side decides when to request it and supplies the values, for example `{"doc_id": "plan.md"}` for a prompt that expects a `doc_id` parameter.